# Two Platforms, One Model List: Threshold Compaction on Google-Managed Google Cloud and Anthropic-Hosted Foundry

Long conversations eventually approach the limit of a model's context window. Threshold compaction addresses this on Claude Platform by having the API write a summary of older context partway through an ordinary request, triggered when input tokens reach a threshold. In the Messages API that trigger is 150,000 tokens by default and can be no lower than 50,000.

Support for the feature varies by platform, but two platforms match each other exactly: Claude Models on Google Cloud (Google managed) and Microsoft Foundry (hosted on Anthropic). On both, threshold compaction has beta status, is reached through the Messages API, and covers the same seventeen models.

| Family | Supported versions |
| --- | --- |
| Claude Fable | 5.2, 5.1, 5 |
| Claude Mythos | 5.2, 5.1, 5 |
| Claude Opus | 5.6, 5.5, 5, 4.8, 4.7, 4.6 |
| Claude Sonnet | 5.6, 5.5, 5, 4.6 |
| Claude Haiku | 5.5 |

A team that runs Claude Sonnet 4.6 on the Google-managed offering would therefore find the same model supported for threshold compaction on Anthropic-hosted Foundry.

Neither platform lists the feature under Managed Agents. The same absence holds for Microsoft Foundry (hosted on Azure). Claude Models on Google Cloud (Anthropic managed) is a separate offering, and it does have a Managed Agents entry, so the words "Google managed" matter when reading availability.

Beta status has a practical consequence. Claude Platform uses beta headers to open up experimental features and new model capabilities ahead of their arrival in the standard API. For threshold compaction on the Messages API, the required header value is `compact-2026-01-12`.